**Q: I want Claude to be able to look up tickets in our tracker, open new ones and edit them. In MCP terms, what am I building?**

You're building tools. In the Model Context Protocol (MCP), tools are the actions that Claude can perform, and search, create and modify are typical examples, matching your three operations. They differ from the other two things an MCP server exposes: resources, which are data Claude can access, and prompts, which are predefined interactions. Every MCP tool must declare two annotations, `readOnlyHint` and `destructiveHint`, which tell Claude and users whether the tool only reads data or can modify or delete it. That distinction separates your lookup tool from your edit tool.